**Block all desktop extensions** is a beta control on Enterprise plans that turns off desktop extensions, the local MCP servers members install in Claude Desktop, for an organization's members. It covers even the extensions on the organization's allowlist and requires Claude Desktop 4.29.0 or later. The next time Claude Desktop gets the setting, installed extensions stop working and the extension directory is hidden. The effect reaches only accounts in the organization.